A construction-estimating product calls Claude in Microsoft Foundry through a deployment hosted on Anthropic. Its team has registered contractor firms as user profiles, which attribute requests to end customers, in an organization on the Claude API. The developer now asks how the Foundry side gets connected to those records.

The connection is a link, and what gets linked is the organization that holds the Foundry resource. It is arranged through the Anthropic account team. The developer sends them two values:

- the Azure tenant ID of the Foundry resource
- the ID of the organization that creates the user profiles

After sending these, the team waits for the account team to confirm the link. Only then should the estimating product begin adding profile IDs to requests in the `anthropic-user-profile-id` header. Before the link exists, a request carrying the ID of one of those profiles returns a `400`.